Priya administers tools for a design agency and has been asked to let Claude work with the team's Notion workspace. She has the connect form open, but she doesn't know which account to use, what the form expects her to paste, or which address Claude should be allowed to reach.

Claude Tag has per-service connection guides written for admins in her position. Each guide handles exactly one service and answers three questions: how to create the credential as a dedicated identity, what to paste into the connect form, and which **Allowed websites** value to enter, meaning the URL to allow. Priya opens the Connect Notion guide and works through those steps in order. The dedicated identity matters because everyone in a channel where the connector applies can use it through Claude, so she should not connect her personal login.